A school's Mac administrator, Owen, noticed that Claude Desktop on some staff laptops had an update ready yet had not restarted over the weekend. Those Macs had been left with the keychain, the macOS store for passwords, locked.

The delay was intended. Claude Desktop v5.11492.0 (2026-11-12) changed automatic restarts for updates on macOS so that they wait while the keychain is locked, for up to 72 hours. A restart put off for this reason is not a sign of a failed update.

If Owen needs restarts to happen on a schedule whatever the keychain's state, two settings fit: `autoUpdaterEnforcementHours` and `installedUpdateEnforcementHours`. A locked keychain doesn't delay restarts that are timed by either of them.